**Q: Since our admin added settings in the claude.ai console, Claude Code refuses my prompts. My laptop's managed policy has an `apiKeyHelper`. Is that related?**

It may be. When server-managed settings are the selected managed source, an `apiKeyHelper` in the machine's managed settings file or MDM policy isn't in effect. Claude Code v2.1.314 or later then refuses prompts in a session that would use a saved claude.ai login, if both of these are true:

1. The file or policy turns on a cloud provider, or any source sets an API address other than Anthropic's.
2. The server-managed settings set no helper and don't name Anthropic's API address.

If either condition is false, this particular refusal doesn't occur.